# Recipe: a Claude Code lint hook that logs where it is running

This recipe attaches a script to file edits in Claude Code and has it record its surroundings. Hooks are actions that Claude Code runs automatically at points in a session, and a command hook runs a shell command.

First, register the script in a settings file so that it runs only after Claude writes or edits a file:

```json
{
  "hooks": {
    "PostToolUse": [
      {
        "matcher": "Edit|Write",
        "hooks": [
          { "type": "command", "command": "/path/to/lint-check.sh" }
        ]
      }
    ]
  }
}
```

Then open `lint-check.sh` with these lines, ahead of the lint command:

```bash
#!/bin/bash
echo "dir: $(pwd)" >> ~/lint.log
if [ "$CLAUDE_CODE_REMOTE" = "true" ]; then
  echo "remote web environment" >> ~/lint.log
fi
if [ -n "$CLAUDE_CODE_BRIDGE_SESSION_ID" ]; then
  echo "Remote Control: $CLAUDE_CODE_BRIDGE_SESSION_ID" >> ~/lint.log
fi
```

The script can read these variables because handlers run with Claude Code's environment. `$CLAUDE_CODE_REMOTE` equals `"true"` in remote web environments. The local CLI leaves it unset, so the first branch is skipped there.

The second variable concerns local sessions. Claude Code v2.1.199 and later sets `$CLAUDE_CODE_BRIDGE_SESSION_ID` to the Remote Control session ID for as long as the local session has an active Remote Control connection.

The `pwd` line normally prints the session's current directory, since that is where handlers run. It prints something else if that directory is gone, as happens when another shell removes a worktree or temp directory partway through a session. Claude Code then tries the session's starting directory, the project root, your home directory and the system temp directory, in that order, and runs the command hook from the first that exists. To confirm a fallback, look in the debug log, where a warning names the directory chosen.